**`items.sources.guest_policy` in `anthropic_beta_claude_tag_slack_channels`**

`items.sources.guest_policy` is a read-only attribute of the `anthropic_beta_claude_tag_slack_channels` data source in the Anthropic Terraform provider, which is in public beta. The data source lists the Claude Tag channels of one Slack workspace, and this attribute reports the settings level that a channel's `guest_policy` setting comes from. Its nested schema has six members, all read-only: `default`, `slack_channel`, `slack_default`, `slack_grid_channel`, `slack_parent_channel` and `slack_workspace`.

```hcl
data "anthropic_beta_claude_tag_slack_channels" "example" {
  slack_workspace_id = "T0123ABCD"
  include_inherited  = true
}

output "guest_policy_source" {
  value = data.anthropic_beta_claude_tag_slack_channels.example.items[0].sources.guest_policy
}
```